**Access to earlier chats and tasks (Claude Desktop on 3P)**

Access to earlier chats and tasks is a Chat capability in Claude Desktop on third-party (3P) that requires version 19.56994.0 or later. With it, Claude in a Chat conversation can search the user's other chats and tasks on the device and read them. Claude does not have to ask first before doing so. This access can be turned off.